`inference_hooks_request_denied` names a compliance activity type. It belongs to Inference hooks, the Claude Enterprise feature in which an organization's AI security server returns an allow or deny verdict on governed requests. Every denial is recorded as one of these activities, and the place to find them is the Activity Feed. A webhook failure, such as a timeout or a non-200 status from the server, never becomes a deny; the organization's failure handling setting governs those cases.